**Q: My plan was to group streamed chunks by `parent_tool_use_id` so that each subagent gets its own pane in my UI. But on every `StreamEvent` in the Python Agent SDK the value is empty. Is that a bug?**

It isn't a bug, and that plan won't work. In the Python Agent SDK (`claude-agent-sdk`), `StreamEvent.parent_tool_use_id` is always `None`. A `StreamEvent` is a partial message update, delivered when `include_partial_messages=True` is set in `ClaudeAgentOptions`, and these events are emitted for the main session only. There is no subagent stream in them to group.

To attribute output to a subagent, use complete messages such as `AssistantMessage`. In practice, stream events can drive the live view of the main session, while the subagent panes fill from complete messages.